**The `app.kubernetes.io/component=gateway` selector in tunnel verification**

`app.kubernetes.io/component=gateway` is the label selector that picks the gateway pods of a Claude Enterprise MCP tunnel installed with Helm. Verification after a forward proxy setup uses it twice: once to list the pods, and once to read the logs of their `tunnel-client` containers, filtered for two messages.

```bash
kubectl -n mcp-tunnel get pods -l app.kubernetes.io/component=gateway
kubectl -n mcp-tunnel logs -l app.kubernetes.io/component=gateway -c tunnel-client --prefix --tail=-1 |
  grep -E "relay authenticated|at capacity"
```

An install with another install name uses that name wherever `mcp-tunnel` appears.